**Q: I use AI at work in a pretty haphazard way. Is there a course that gives me an actual method for working with it?**

Look at "AI Fluency: Framework and foundations", a free course at Claude Academy (academy.claude.com) from Anthropic's education team. It teaches you to collaborate with AI effectively, efficiently, ethically, and safely.

The method it uses is called the 4D framework, named for its four parts: Delegation, Description, Discernment, and Diligence. The course belongs to the AI Fluency group at Claude Academy, which focuses on mindsets and mental models that hold up as models and features change.